Bench researchers, computational scientists and clinical scientists who work in the life sciences, including those who have never used AI, have a Claude Academy course built for them. It teaches mainly by practice: the majority of its lessons are exercises done directly in Claude, and each one fits into 2 to 7 minutes. That course is AI Fluency for Scientists (beta).